**Q: Checking my understanding: if I give the Claude Code Base Action a bare executable name for my own Claude Code build, it only searches `PATH`, correct?**

Correct. In the Claude Code Base Action (`anthropics/claude-code-base-action@beta`), the GitHub Action that installs and runs Claude Code, the `path_to_claude_code_executable` input points to a custom Claude Code executable. A name without a slash is looked up on `PATH` only, so a bare name has to match something on `PATH`. A companion input, `path_to_bun_executable`, points to a custom Bun executable. Both inputs are optional, and both default to an empty string.